**Update it or archive it? Our two runbooks disagree about a half-created workspace.**

*Both cover `workspace_created_incomplete` on a Claude Admin API workspace create, under the Enterprise Frontier Safeguards beta. One says update, the other says archive and recreate.*

Each is right for a different organization. The general rule is to follow the response's message, which usually says to update the workspace that `error.details.workspace_id` names. The exception is an organization with Legacy Zero Data Retention (ZDR): if the message says to update the workspace, archive that workspace and create a new one instead. So find out whether your organization has Legacy ZDR and keep the matching runbook. Neither version should simply resend the failed create, since the workspace already exists and you would end up with two.